# Worked example: classifying outcomes in the TypeScript Claude Agent SDK

A result message answers two separate questions. Its `subtype` says how the agent loop terminated. Its `stop_reason` (`string | null` in TypeScript, `str | None` in Python) says why the model stopped generating on the last turn. This function combines them for an `SDKResultMessage`:

```typescript
function describe(message: SDKResultMessage): string {
  if (message.stop_reason === "refusal") return "Model declined the request";
  switch (message.subtype) {
    case "success":
      return message.is_error ? "API request failed" : "Loop ended";
    case "error_max_turns":
      return "Hit maxTurns";
    case "error_max_budget_usd":
      return "Hit maxBudgetUsd";
    case "error_during_execution":
      return "Interrupted by an error";
    case "error_max_structured_output_retries":
      return "No valid structured output";
    default:
      return "Unhandled subtype";
  }
}
```

A cancelled request is one cause of `error_during_execution`. The structured-output subtype appears when all attempts within the retry limit failed validation, or when a model fallback retracted completed output and no retry succeeded.

Other common `stop_reason` values are `end_turn`, a normal finish, and `max_tokens`, the output token limit. An error result produced by the loop repeats the value from the last assistant response. The result that Claude Code synthesizes after a session crash has `null`.

What follows an error result depends on the input style:

- **Single-shot `query()`:** the final result message arrives first, and then an error with the failure text, such as `Reached maximum number of turns`, is raised on purpose. The Claude Code process exits with a nonzero code.
- **Streaming input:** the session survives and accepts new messages, except after a crash. The TypeScript loop over `query()` still throws when the last response ends in an error result.

Either way, code that must continue past the loop needs a try block around it.